`text` blocks carry user prompts in session transcripts from Anthropic's Compliance API, for local sessions (on users' machines) and remote sessions (in the cloud) alike. Assistant responses are included as text output only. Tool calls and their results appear as well, with a size limit: each `tool_use` input and each `text` entry in a `tool_result` is truncated to 10,000 bytes by default, and up to about 1 MiB each is available on request. File text that Claude reads through tools in a local session is subject to the same truncation.